**Claude Tag Bundle Domains endpoints**

The Claude Tag Bundle Domains endpoints belong to the beta organization part of the Claude API. They manage the hosts that a Claude Tag Bundle allows or blocks, and each such allow or block entry is called a Bundle Domain. Five operations are available: List, Create, Get, Update and Delete. All of them sit under one base path, which takes the Bundle's identifier:

```
/v1/organizations/claude_tag/bundles/{bundle_id}/domains
```

Get, Update and Delete add a `{domain_id}` segment to address a single Bundle Domain.